**`thinking: { type: "disabled" }`: where it works and where it fails**

`thinking: { type: "disabled" }` asks the Claude API to run a request without extended thinking. Acceptance depends on the model and on the effort level set in `output_config.effort`.

| Model | Result |
|---|---|
| Claude Opus 5.6, Claude Sonnet 5.6, Claude Opus 5.5 | 400 at every effort level |
| Claude Opus 5, effort `high` or lower | accepted |
| Claude Opus 5, effort `xhigh` or `max` | 400 |

Among these four models, only Claude Opus 5 can have thinking turned off.